Comparables, methodology, and a firm's own review standards are the three things a valuation is checked against in one of Anthropic's agent templates for financial services. The agent that runs this check is Valuation reviewer. It is among the five finance and operations roles in the ten pre-built agent reference architectures that Anthropic has shipped for use with Claude.